**From retrieved snippets to an answer readers can verify**

A recipe site runs its own retrieval step over thousands of articles and wants Claude's reply to show which retrieved passages support it. The site needs two things: a way to pass the output of its RAG (retrieval-augmented generation) pipeline as first-class content blocks, and citation support that comes with them. The Claude API feature that provides both is search results.